**Q: What does Claude Code's sandboxing actually restrict?**

Two things: files and network access. As Anthropic described it on October 8, 2025, Claude Code's sandboxing is built on operating system-level features and rests on two boundaries. Filesystem isolation ensures that Claude can access or modify only specific directories, which Anthropic calls particularly important for preventing a prompt-injected Claude from modifying sensitive system files. Network isolation ensures that Claude can connect only to approved servers, which prevents a prompt-injected Claude from leaking sensitive information or downloading malware.